An invoice-processing backend already has its SPIRE issuer registered with Anthropic and a service account created. What remains is telling Anthropic that this worker's identity should act as that account when calling the Claude API.

That link is a federation rule in Workload Identity Federation. It matches the SPIFFE ID and audience in the worker's JWT-SVID (its signed identity token) and names the target account:

```json
{
  "name": "spire-inference-worker",
  "issuer_id": "fdis_...",
  "match": {
    "subject_prefix": "spiffe://prod.example.com/ns/inference/sa/worker",
    "audience": "https://api.anthropic.com"
  },
  "target": {
    "type": "service_account",
    "service_account_id": "svac_..."
  },
  "workspace_id": "wrkspc_...",
  "oauth_scope": "workspace:developer",
  "token_lifetime_seconds": 600
}
```

Enter these values in the Claude Console wizard or send them to the Admin API. The created rule has an ID of the form `fdrl_...`, which goes in the worker's `ANTHROPIC_FEDERATION_RULE_ID` environment variable.